Tier 1 SDKs for the Model Context Protocol (MCP) have two deadlines in each specification release cycle. They publish beta versions 1.5 months before the release and stable versions before the specification is published. The beta gives client and server developers half a month to report issues before hard freeze, the point 1 month before release when only critical fixes are allowed. The deadlines cover the features required by the tiering policy, not experimental features or extensions. SDKs in other tiers are encouraged to publish betas on the same schedule.